**A button labelled "Revoke all access"**

A developer at a wedding-photography marketplace adds a red button to the admin panel and labels it "Revoke all access". It calls `POST /v1/organizations/users/{user_id}/sign_out`, the Admin API request that signs a Claude Enterprise member out on every browser and device. The endpoint is in beta and needs the `write:members` scope.

The label promises more than the request delivers. These all survive it:

- API keys, including Admin API keys that the person created
- OAuth tokens issued for other organizations
- OAuth tokens issued to the person's account rather than to an organization
- Claude Code cloud sessions
- Routines that run on a schedule or on GitHub events
- Computers linked to Cowork

The member also keeps their seat and role and can sign in again right away. "Sign out of all devices" is an accurate label, with the list above shown beside it.